The owner of a small landscaping business hears from her brother-in-law about a way to "get a piece" of Anthropic. He admits that it is a few steps removed from the company, but he finds nothing obviously wrong with it. She wonders whether to give it the benefit of the doubt until a problem turns up.

Anthropic advises the opposite starting point. Anyone who is offered a way to participate in an investment in Anthropic, even on an indirect basis, should assume that the offer is invalid, and would be investing at their own risk. Being several steps removed does not exempt the arrangement, because indirect participation is covered explicitly. Her default should be that the deal is invalid, and Anthropic strongly encourages seeking independent legal and financial advice before investing in any such opportunity.